**Is it safe to add a tool halfway through a conversation?**

*I register new tools as my Claude Sonnet 5.6 agent progresses, and I pass its thinking blocks back untouched. Messages stay as they were, so I assumed nothing could break.*

The tool list counts as history. Under the Claude API's preserved-thinking check, each thinking block is bound to the conversation that produced it, and that covers three things: the system prompt, the tool list and the earlier messages. Change any of them after the block was produced, and a request that sends the block back can fail with a 400 saying "The block is bound to a different conversation."

Claude Sonnet 5.6 enforces this on every account, so keep all three stable while those thinking blocks remain in the history.